**The resource lifecycle in Claude Managed Agents**

Claude Managed Agents is a hosted REST API without an SDK of its own. Python programs reach it through the standard Anthropic SDK's beta surface, mainly `client.beta.agents`, `client.beta.sessions` and `client.beta.sessions.events`. A run involves three resources: an agent, an environment and a session.

The *agent* carries the model, system prompt and tools. The built-in agent toolset is one entry in the `tools` list and can sit beside custom tools. This entry enables it with the `always_allow` permission policy:

```python
{"type": "agent_toolset_20260401",
 "default_config": {"enabled": True,
                    "permission_policy": {"type": "always_allow"}}}
```

The *environment* is created before the session, here as a cloud environment with limited networking. The *session* then joins the two, naming the environment's ID and the agent's ID and version:

```python
env = client.beta.environments.create(
    name="demo-env",
    config={"type": "cloud", "networking": {"type": "limited"}},
)
session = client.beta.sessions.create(
    environment_id=env.id,
    agent={"type": "agent", "id": agent.id, "version": agent.version},
    title="Demo session",
)
```

Cleanup is done by archiving, with one `archive` call per resource type:

```python
client.beta.sessions.archive(session.id)
client.beta.environments.archive(env.id)
client.beta.agents.archive(agent.id)
```

The MongoDB Atlas cookbook, published June 22, 2026, does not archive as soon as its event loop ends. It first waits for the session to reach idle status, using a helper of its own named `wait_for_idle_status`, and then archives the session, the environment and the agent in that order.